Cost reports should not be built on the token estimate that accompanies a diagnosed prompt cache miss on the Claude API. The estimate comes from byte lengths measured before tokenization, so it may not agree with `usage.input_tokens` and is sometimes larger. Its purpose is to show roughly how many input tokens followed the point where two requests diverged, and therefore how much cacheable prefix was lost. Cache diagnostics supplies it on `model_changed`, `system_changed`, `tools_changed` and `messages_changed` results as `cache_missed_input_tokens`.